**Rivet SDK skill: the confirmed client lifecycle**

The Rivet SDK skill in the partner-built Zoom plugin for Claude confirmed a three-step lifecycle in the Zoom Rivet sample repositories. First, each module client is instantiated with auth options and receiver options. Second, handlers are registered before or near startup. Third, one call bootstraps the receiver/server:

```js
client.start()
```

Zoom Rivet itself is described by the skill as an orchestration layer over API operations, webhook events and OAuth.